Bondery is a plugin listed in the Claude marketplace at claude.com/marketplace/plugins/bondery. Its listing calls it "a personal relationship manager (PRM) for the people who matter." Four uses are given for it: briefing yourself before a meeting, getting to know someone, saving a conversation, and knowing who to reach out to.